**What kinds of input can an MCP server ask a Claude Code user for mid-task? Is it only text forms?**

Forms are one of two options. The mechanism is called elicitation, and a server can request input in either form mode or URL mode.

In form mode, Claude Code shows a dialog whose fields the server defines, for example a project name and a due date. You fill them in and submit.

In URL mode, Claude Code asks whether you want to open a link in your browser. Servers choose this mode when the flow finishes somewhere outside the terminal, with sign-in as the typical example.